**Download file content: older images and missing originals**

`GET /v1/compliance/apps/chats/files/{claude_file_id}/content`, the Claude Compliance API's "Download file content" endpoint, usually delivers a JPEG copy in two cases. The first is an image file created before December 15, 2026 (UTC). The second is an image whose original is unavailable, whatever its creation date. The copy may be resized, and it carries no embedded metadata such as location or Content Credentials, so it can differ from the original in format, dimensions and metadata.